**In what order do the blocks come back when Claude runs code? I'm rendering them as a timeline in our UI.**

A Claude API response that used the code execution tool alternates between actions and outcomes. Each `server_tool_use` block holds a command that Claude ran, and these blocks are interleaved with their tool result blocks. Claude's text follows them. That maps well to a timeline: command, result, command, result, then the written answer. To see a real payload with the Python SDK, dump the `response` returned by `client.messages.create(...)`:

```python
print(response.to_json())
```

One gap needs handling if you also offer client tools that your app runs. When Claude calls one alongside code execution, the code execution call arrives without its result, which comes in a later response after you return the client tools' `tool_result` blocks.